**Unexpected plus related plus serious**

An adverse event that is at once unexpected, related to the intervention and serious must go to the FDA and the IRB on an expedited basis. Being listed somewhere does not settle the first test: an event named in the Investigator's Brochure, device labeling/IFU, Protocol Section 3.3 or FDA-approved labeling is still unexpected if it is more severe, more frequent or in a different body system than described, and an unlisted event is unexpected too. Anthropic's clinical-trial-protocol skill (anthropics/healthcare) calls the three-part combination a SUSAR, a Suspected Unexpected Serious Adverse Reaction.